# Briefing: Zoom RTMS stop reasons for failures, Contact Center and revocation

**Scope.** Zoom RTMS, Zoom's interface for sending media data to a client, identifies why a stream stopped with a number from the `RTMS_STOP_REASON` enum. This briefing covers the failure codes, the Contact Center codes and the revocation code, as listed by the RTMS data types reference in the Zoom plugin for Claude (`partner-built/zoom-plugin`, repository `anthropics/knowledge-work-plugins`).

**One code with a warning.** Value 8, `STOP_BC_STREAM_REVOKED`, says that the stream was revoked. The reference tells developers to delete assets when this reason arrives.

**Faults and lost connections.** An internal error is 10 `STOP_BC_INTERNAL_EXCEPTION`, and a connection timeout is 11 `STOP_BC_CONNECTION_TIMEOUT`. Interruptions occupy 12 to 14, in the order instance, signal and data connection. Abnormal closes are 15 for the signal connection and 16 for the data connection. Then come 17 `STOP_BC_EXIT_SIGNAL` (an exit signal was received), 18 `STOP_BC_AUTHENTICATION_FAILURE` and 19 `STOP_BC_AWAIT_RECONNECTION_TIMEOUT`. A keep-alive request is the server's heartbeat ping to the client, and missing three of them produces 24 `STOP_BC_KEEP_ALIVE_TIMEOUT`.

**Zoom Contact Center (ZCC).** When the Contact Center customer disconnects, the reason is 21 `STOP_BC_CUSTOMER_DISCONNECTED`; when the agent does, it is 22 `STOP_BC_AGENT_DISCONNECTED`. A stop triggered by the ZCC Voice API is 25 `STOP_BC_MANUAL_API_TRIGGERED`. The last value, 26 `STOP_BC_STREAMING_NOT_SUPPORTED`, indicates a queue that does not support streaming.